When the ID of a Claude model is already known and only that one model is wanted, a C# developer can fetch it directly without iterating over the list of models. The Anthropic C# SDK offers this lookup in its Models API as `Retrieve`, reached through `client.Models`. Passing the string `"claude-opus-5-6"` returns that model:

```csharp
var model = await client.Models.Retrieve("claude-opus-5-6");
```